**Q: I edited our managed settings yesterday, and now `/login` on test machines shows an error beginning `gatewayInternalNetworks in managed settings`. Will Claude Code just ignore the bad value?**

It won't. `gatewayInternalNetworks` is the managed setting that declares the internal network block for a Claude apps gateway, and its value has to pass validation rules. A message with that opening means your value breaks one of them, and the message tells you which. While the value stays invalid, Claude Code refuses new gateway sign-ins on that machine. Correct the entry the message names in the managed settings source that you deploy, then run `/login` again.